**Fill in** and **Type it instead** are the two choices offered when Claude, working in the Claude Desktop built-in browser, finds a one-time sign-in code in a connected app such as email. **Fill in** uses the code Claude found, while **Type it instead** lets the user enter it. A found code is seen by Claude and stays in the chat, whereas the secure form is designed to keep a typed code out of it. Sign-in codes aren't available in some organizations, and on Team and Enterprise plans an owner controls whether Claude can find codes.